**Blocks that build up and blocks that arrive whole**

Not every content block in a Claude Messages API stream is delivered the same way. A content block is one part of a response, framed by a `content_block_start` event and a `content_block_stop` event. A web search on `claude-opus-5-6` shows two delivery patterns next to each other.

The search call builds up gradually. Its block opens almost empty, with a type, an identifier, a tool name and an input object that has no keys yet:

```sse
event: content_block_start
data: {"type":"content_block_start","index":1,"content_block":{"type":"server_tool_use","id":"srvtoolu_014hJH82Qum7Td6UV8gDXThB","name":"web_search","input":{}}}
```

The input follows in `content_block_delta` events whose delta type is `input_json_delta`. Each one carries a `partial_json` string. In a sample stream the seven fragments were an empty string, `{"query`, `":`, ` "weather`, ` NY`, `C to` and `day"}`. The cuts fall inside words and inside JSON syntax, and only the concatenation is the complete input: `{"query": "weather NYC today"}`. A `content_block_stop` event then ends the block.

The results in that sample arrived whole. The `web_search_tool_result` block at index 2 held its full results array inside `content_block_start`, and the very next event was `content_block_stop`. No delta came between them. A client that builds every block from deltas alone would record this block as empty.

Inside the array, each object is marked `"type":"web_search_result"` and has a `title`, a `url`, an `encrypted_content` string and a `page_age`. Since `page_age` can be `null`, code that displays it needs a branch for the missing value.

A parser thus treats the start event's content as real data and adds deltas only where they occur.